Copying an example into a plant nursery's care-tips widget, a Ruby developer notices that it names the Claude model with a quoted symbol. The rest of the app uses a capitalized constant, so he starts writing a lookup table to translate one into the other.

No translation is needed with the Anthropic Ruby SDK. Enum parameters, meaning parameters with a set of named values, have a "relaxed" type: they accept the SDK's constant or its literal value. For `model`, both `Anthropic::Model::CLAUDE_OPUS_5_6` and `:"claude-opus-5-6"` are allowed.

```ruby
anthropic = Anthropic::Client.new
question = [{role: "user", content: "How often should I repot a fern?"}]

anthropic.messages.create(max_tokens: 1024, messages: question, model: Anthropic::Model::CLAUDE_OPUS_5_6)
anthropic.messages.create(max_tokens: 1024, messages: question, model: :"claude-opus-5-6")
```

What the constant adds is type information. SDK enums are tagged symbols, and passing the constant preserves that tag for Sorbet.